When finished dreams clutter the default list in the Claude API's Dreams API (research preview), they can be hidden by archiving them. This works for dreams, the asynchronous jobs that reorganize a memory store, once they have reached `completed`, `failed`, or `canceled` status. There is no way to reverse the step afterward, so a developer should be sure before sending it. The request that hides a dream is a POST to `/v1/dreams/{dream_id}/archive`, known as Archive a Dream.